**Q: Client got `"resultType": "input_required"`. Retry right away or wait?**

That depends on whether the result contains `inputRequests`. The value marks an `InputRequiredResult`, the response an MCP server uses under the 2026-07-28 specification to say a request needs more input before it can be completed.

If `inputRequests` is present, it is a map of requests from the server, such as `elicitation/create`, `sampling/createMessage` or `roots/list`. The client MUST construct the requested inputs before retrying the original request, so resending at once is not allowed. If the result does not contain `inputRequests`, the client MAY retry the original request immediately. Such a result should carry `requestState`, since servers MUST include at least one of the two fields, and the client MUST echo that exact value on the retry.